`client.beta.deployments.unpause` is the Python and TypeScript SDK method for UnpauseDeployment in Claude Managed Agents (beta). It applies to a scheduled deployment, meaning an agent run on a cron schedule, that was previously paused. The underlying request is:

```
POST /v1/deployments/{deployment_id}/unpause
anthropic-beta: managed-agents-2026-04-01
```

The schedule resumes from its next occurrence. There is no backfill: firings that fell inside the pause are not run afterward.